**Agent Skills and real expertise**

An effective Agent Skill is grounded in real expertise, and the key to getting there is feeding domain-specific context into the creation process. Two routes supply that context. One is extraction: a person works through a hands-on task with an agent and pulls the skill out of that session. The other is synthesis: existing project artifacts serve as the raw material from which the skill is built.